# Worked example: reading the sample data in initiating-coverage Task 4

Step 2 of Task 4 (Chart Generation) in the initiating-coverage skill, from the anthropics/financial-services repository, loads chart data into Python: revenue by product and geography from the Task 2 financial model (read from Excel or defined by hand), margin series, and discounted cash flow (DCF) sensitivity data from the Task 3 valuation. All numbers below are the skill's illustrative samples.

**Margins.**

```python
gross_margin = [58.0, 59.2, 60.5, 61.8, 63.0, 64.5, 66.0, 67.0, 67.5, 68.0]
ebitda_margin = [12.0, 15.5, 18.8, 22.0, 25.0, 28.0, 30.5, 32.0, 33.0, 34.0]
fcf_margin = [8.0, 11.0, 14.5, 18.0, 21.0, 24.0, 26.5, 28.0, 29.0, 30.0]
```

For chart_10, gross margin is Gross Profit / Revenue, and for chart_11, EBITDA margin is EBITDA / Revenue, both from the Income Statement tab. Free cash flow for chart_12 is CFO (cash flow from operations) minus CapEx, from the Cash Flow Statement tab.

**DCF sensitivity.**

```python
wacc_values = [7.0, 8.0, 9.0, 10.0, 11.0, 12.0]
terminal_growth = [1.5, 2.0, 2.5, 3.0, 3.5]

dcf_sensitivity = np.array([
    [66, 71, 76, 82, 89],
    [58, 62, 67, 72, 78],
    [52, 55, 59, 63, 68],
    [47, 50, 53, 56, 60],
    [42, 45, 48, 51, 54],
    [39, 41, 44, 46, 49]
])
```

Each cell of this NumPy array is a price per share. Rows follow WACC (weighted average cost of capital) and columns follow terminal growth, so a WACC of 9.0 with growth of 2.5 falls in the third row and third column, at 59.

The mandatory chart_28 DCF Sensitivity takes its data from the Sensitivity Analysis tab. The other five Task 3 charts are chart_29 DCF Waterfall (Enterprise Value components on the DCF tab), chart_30 Trading Comps Scatter and chart_31 Peer Multiples (Comparable Companies tab), and the mandatory chart_32 Valuation Football Field and chart_33 Price Target Scenarios (Valuation Summary tab). Chart_33 may instead be calculated from scenarios.